SlidesGPT is a plugin in the Claude marketplace for making presentations and slides with AI, and it provides two tools. Its listing gives their names as follows:

```
create_slides
apply_theme
```

The first tool listed is `create_slides` and the second is `apply_theme`. No other tools appear in the SlidesGPT listing.